**Why the test prompts are number theory puzzles**

Hard questions give a prefix check test something to examine. On the Claude API, `claude-opus-5-6` with `"type": "adaptive"` thinking may answer a simple prompt without producing a `thinking` block, and a history without one cannot show a mismatch, however you edit it. Prompts like these, in Python, are meant to make the model think:

```python
user_turns = [
    "How many positive integers below 500 have exactly 6 positive divisors?",
    "How many have exactly 8?",
    "How many have exactly 10?",
]
```

A history that lacks thinking is the thing to rule out when a deliberate prefix change, sent with the `thinking-binding-controls-2026-08-01` beta header, produces an empty `input_transformations`.